**I'm new to this. What exactly do I edit in my Python call to get from a thinking budget to the adaptive kind?**

There are three edits: delete `budget_tokens`, change the thinking type to `"adaptive"`, and add `output_config` with an `effort` level, which now governs how deeply Claude thinks. This Messages API request to Claude Sonnet 4.6 uses extended thinking, the budgeted mode:

```python
client = anthropic.Anthropic()
prompt = "A $120 jacket is 25% off. What do I pay?"

response = client.messages.create(
    model="claude-sonnet-4-6",
    max_tokens=16000,
    thinking={"type": "enabled", "budget_tokens": 10000},
    messages=[{"role": "user", "content": prompt}],
)
```

With adaptive thinking, the call becomes:

```python
response = client.messages.create(
    model="claude-sonnet-4-6",
    max_tokens=16000,
    thinking={"type": "adaptive"},
    output_config={"effort": "high"},
    messages=[{"role": "user", "content": prompt}],
)
```

Note that `effort` sits in `output_config`, a separate argument from `thinking`. The model, `max_tokens` and messages are identical in both calls.